A podcast search tool estimates request size from word counts, using a ratio its developer worked out on Claude Haiku 4.5. He is moving to a model with a 1M-token context window and plans to load 700,000 words of transcripts at once.

That ratio depends on the tokenizer, which turns text into tokens. On the current Claude tokenizer, introduced with Claude Opus 4.7, 1M tokens is roughly 555k words or 2.5M Unicode characters. Models before that tokenizer fit about 750k words in 1M tokens.

His 700,000 words would pass under the older ratio but exceed the roughly 555k words that fit on the current tokenizer. For models using it, he should update the estimator to the newer figure and trim or split the transcript set.